The Create a Message endpoint of the Claude API answers with a response that carries a stop reason and a `usage` object. Among the figures in `usage` are cache token counts and thinking token counts. The endpoint's reference, `https://platform.claude.com/docs/en/api/messages/create.md`, describes the response fields and the possible stop reasons, and it also lists the event types that appear when the response is streamed.